Maryam Katz maintains an MCP server for her company's ticketing system. Teams mark the whole server `alwaysLoad` so its common tools are ready, but one bulky reporting tool is rarely needed, and she would like it to stay out of the way until it is.

Claude Code 2.1.285 lets a single tool opt out. A tool that sets its own `_meta['anthropic/alwaysLoad']` to false stays deferred, meaning it is not loaded up front, even when its server is set to `alwaysLoad`. This applies to servers configured through `--mcp-config`, the Agent SDK or a plugin.

Maryam sets `_meta['anthropic/alwaysLoad']` to false on the reporting tool alone, and the server-wide setting keeps covering the rest.